`fix-lint` is a sample skill in the `code-quality` template of the create-cowork-plugin skill, in Anthropic's knowledge-work-plugins repository. Its first instruction to Claude is to run the linter:

```
npm run lint -- --format json 2>&1
```

Claude is then told to parse the output and handle each issue by kind. Auto-fixable issues are fixed directly, manual-fix issues are corrected following project conventions, and issues that require architectural changes are skipped. After all fixes, the linter is run again to confirm clean output.